**Someone on my team keeps saying our Claude eval has a "conflation" problem in the harness. What do those words mean?**

The harness is the code around the model call: everything in your eval that wraps the request to the Claude API. Conflation is its central failure mode. It happens whenever something that didn't come from the model lands in the same column as a genuine model result.

Typical artifacts are an infrastructure error, a truncated response, a broken tool, or a retry delay. Suppose a tool throws and the case is recorded as 0 next to real wrong answers. The eval now attributes to the model something that belongs to the plumbing. The error runs in both directions, since an artifact can be wrongly credited to the model as well as blamed on it.